Rafael maintains a warehouse help bot that explains forklift procedures to new staff. His company keeps everything on AWS, and supervisors complain that they cannot tell which line of the handbook an answer came from. He wonders whether fixing that means leaving Amazon's cloud.

He can stay where he is. Citations, the Claude feature that ties each claim to the exact supporting passage in a supplied document, works through the Messages API on three Amazon options: Amazon Bedrock, Amazon Bedrock (bedrock-runtime) and Claude Platform on AWS. All models are covered on each, and the status is stable.

Rafael passes the handbook as a `document` content block and enables the feature on that block, written here as a Python dictionary:

```python
{
    "type": "document",
    "source": {
        "type": "text",
        "media_type": "text/plain",
        "data": "Lower the forks before parking.",
    },
    "title": "Forklift handbook",
    "citations": {"enabled": True},
}
```

For plain text, each citation has type `char_location` and reports `start_char_index` and `end_char_index`, which his interface can highlight.